**The `options` field of `modelPicker` in Claude Code**

`options`, inside the `modelPicker` managed setting, lists the rows that Claude Code's `/model` picker shows when `replaceBuiltInOptions` is `true`. A pinned model goes in under its alias, as in `{ "model": "opus" }`, while any other model goes in under the provider's model ID. Fallback versions need entries too, using the provider's IDs, so that automatic model fallback keeps working. For example, add versions 4.8, 5, and 5.5 if Opus isn't pinned, and versions 5 and 5.5 if Sonnet isn't pinned.